**Can users of my Claude Managed Agents app watch an answer appear while the model is still writing it, the way chat products do?**

Yes, with event deltas, a beta feature of Claude Managed Agents. Out of the box, the session event stream carries the reply only as a buffered `agent.message` event, and that event is sent after the model request that produced it has finished. Event deltas add two preview event types ahead of it. `event_start` announces the upcoming message, and `event_delta` events carry its text in fragments that you can render as they arrive. You opt in on each stream connection with the `event_deltas[]` query parameter. The preview is best-effort, so show it as provisional text and swap in the buffered `agent.message` when it arrives.